# Opening a Managed Agents event stream in C#

A Claude Managed Agents session reports its activity as server-sent events (SSE). In the C# SDK the methods are beta and live under `client.Beta.Sessions.Events`, with types in `Anthropic.Models.Beta.Sessions.Events`. The order of operations matters: a stream carries only events that occur after it connects, so it has to be open before the user message goes out.

Plain `StreamStreaming` is unsuitable for this ordering, since it makes no connection until your code begins reading from it. Calling it through `WithRawResponse` and awaiting the result gives you a connected stream first. The example assumes a configured `client` and an existing `session`.

```csharp
using Anthropic.Models.Beta.Sessions.Events;

var events = client.Beta.Sessions.Events;
Task Send(BetaManagedAgentsEventParams e) => events.Send(session.ID, new() { Events = [e] });

using var stream = await events.WithRawResponse.StreamStreaming(session.ID);
await Send(new BetaManagedAgentsUserMessageEventParams
{
    Content = [new BetaManagedAgentsTextBlock { Text = "Write a script that prints the first 20 primes" }],
});

await foreach (var e in stream.Enumerate())
{
    switch (e.Value)
    {
        case BetaManagedAgentsAgentMessageEvent message:
            foreach (var text in message.Content.Select(b => b.Value).OfType<BetaManagedAgentsTextBlock>())
                Console.WriteLine(text.Text);
            break;
    }
}
```

`Send` takes the session ID and an `Events` list of `BetaManagedAgentsEventParams`. A user message is one such event, with its text wrapped in a `BetaManagedAgentsTextBlock`.

Reading happens with `await foreach` over `stream.Enumerate()`. Each item's `Value` holds the concrete event, which a `switch` can match by type. The agent's reply arrives as a `BetaManagedAgentsAgentMessageEvent`; unwrap each content block with `.Value`, keep the text blocks with `OfType`, and read `.Text`.

This loop only prints replies. A complete one also answers tool calls, using the permission from `e.EvaluatedPermission?.Raw()` ("allow", "ask" or "deny"), and stops on a final idle or terminated event.